**Useful metadata to log from each Claude reply**

*Setting up logging for Messages API calls. Apart from the generated text, what does the response give me?*

Here is a complete response from `claude-opus-5-6`:

```json
{
  "id": "msg_018gCsTGsXkYJVqYPxTgDHBU",
  "type": "message",
  "role": "assistant",
  "content": [
    {
      "type": "text",
      "text": "Sure, I'd be happy to provide..."
    }
  ],
  "model": "claude-opus-5-6",
  "stop_reason": "end_turn",
  "stop_sequence": null,
  "usage": {
    "input_tokens": 30,
    "output_tokens": 309
  }
}
```

Alongside `content` you get `id`, `type` (set to `"message"`), `role` (set to `"assistant"`), `model`, `stop_reason`, `stop_sequence` and `usage`. Token counts sit inside `usage` as `input_tokens` and `output_tokens`, not at the top level. In this example, `stop_reason` is `"end_turn"` and `stop_sequence` is `null`. A refusal response, where `stop_reason` is `"refusal"`, adds a `stop_details` object that identifies the triggering policy category.